For creating plugin hooks there is the hook-development skill; for integrating MCP (Model Context Protocol) servers there is mcp-integration, when available; and for publishing plugins there is marketplace-publishing, also when available. These three are named as good companions, skills it works well with, in the README of plugin-structure, the plugin-dev skill on Claude Code plugin architecture.